**Auto mode stops again and again for lack of a verdict**

You send another message in Claude Code, Claude tries again, and auto mode halts once more because no safety verdict came back from server-side classifier review. At that point, look at the path your requests take. Streaming responses that get truncated or altered along the way are what to look for. The component to examine for this is any LLM gateway or proxy that carries your Claude Code traffic.